**Adjusting a plugin's installation settings**

Listing a plugin's installation settings is a read, so a Compliance Access Key with `read:compliance_org_data` can do it while the Compliance API is on. Changing those settings is a write, and that key is limited to the read endpoints of the Admin API's Plugins API. The same line separates viewing from creating, changing or deleting a Claude Enterprise plugin, or editing a marketplace's settings. All of those changes take an Enterprise Admin API key with `write:plugins`.